Caylent is a North American cloud consultancy and an AWS Premier Tier Services Partner. It helps more than 1,200 customers build and run their systems on Amazon Web Services. The company built Caylent Accelerate™, an agentic delivery system that runs hundreds of Claude instances in parallel. Anthropic's case study on Caylent says the system finishes migrations in days instead of months.